An organization plugin's installation setting for one target is changed by POST and removed by DELETE on /v1/organizations/plugins/{plugin_id}/installation_settings/{target}. Under `client.Organization.Plugins.InstallationSettings` in the Anthropic Go SDK, the POST is `Update`, giving `*anthropic.PluginInstallationSetting`, and the DELETE is `Remove`, giving `*anthropic.DeletedPluginInstallationSetting`. Pass the target as the string after the context; the plugin ID does not go there. Here `params` is an `anthropic.OrganizationPluginInstallationSettingUpdateParams` and `body` is an `anthropic.OrganizationPluginInstallationSettingRemoveParams`.

```go
setting, err := client.Organization.Plugins.InstallationSettings.Update(ctx, target, params)
removed, err := client.Organization.Plugins.InstallationSettings.Remove(ctx, target, body)
```